# Design note: how much of your network a Claude Enterprise tunnel route opens

A route in a Claude Enterprise MCP tunnel is a single line that pairs a name with an internal server:

```yaml
docs: http://docs-mcp.example.corp:8080
```

The line names a host and a port, and its reach is exactly that wide. Every path served on `docs-mcp.example.corp:8080` becomes available to Claude, and also to any process that can reach the tunnel's proxy. If the same port serves other endpoints beside the MCP one, the route exposes those too, so look at what listens there before you add the line.

**Which servers belong behind a route.** Point routes only at MCP servers that require OAuth. The one other valid target is such a server's authorization server, the service that handles sign-in, and only when sign-in needs it. That need arises in two situations: the authorization server sits inside your network, or its source-IP allowlist blocks Anthropic. In either one, it gets its own route for OAuth sign-in through the tunnel.

**Which addresses the proxy accepts.** The proxy has a set of allowed address ranges, and by default these are the RFC 1918 private ranges. A server whose address falls outside them needs an entry in `upstream.allowed_ips`. Choose the narrowest range that covers the server. Setting this list replaces the default instead of extending it, so the list must also name the ranges where your existing servers live.